A technical writer plans to have Claude Opus 4.8 draft a lengthy installation manual for industrial equipment. Before outlining the job, he asks how much text the model can write back, since that decides whether the manual can be requested whole or chapter by chapter.

For Claude Opus 4.8 (`claude-opus-4-8`), output runs to 128K tokens, tokens being the units in which the model's text is counted. That figure is a ceiling on what the model produces. It is a separate number from the context window, which is 1M tokens by default on the Claude API, Amazon Bedrock, and Google Cloud, and 200K on Microsoft Foundry.

A manual expected to stay under 128K tokens fits within the output limit. Anything longer he should divide across several requests.